# Design note: how Claude Code keeps secrets out of MCP diagnostics

Configurations for Model Context Protocol (MCP) servers can hold tokens, and a server URL can carry secrets once its `${VAR}` references are expanded. Claude Code's MCP messages identify a problem while withholding those values.

**Failed connections.** For `✘ Failed to connect`, Claude Code reports the HTTP status or error code and any text the server returned: on the status line in `claude mcp list`, on the `Issue:` line of `claude mcp get <name>`, and, for the server's text, in the `Issue:` row in `/mcp`. Credential-like text is redacted and the expanded URL is omitted. The `✘ Connection error` status gets no detail at all, because its exception text can embed that URL.

**Failures after sign-in.** If you finish authenticating from `/mcp` and the connection still fails with an HTTP status or transport error code, the message gives the code and the URL's origin: scheme, host, and port when one is named, such as `https://mcp.example.com`. Path and query never appear. For local, project, user, or managed configurations, a `${VAR}` in the host is shown as written. Without a status or code, only the error text is shown.

**Whitespace warnings.** Leading or trailing whitespace in `command`, `url`, any `args` entry, or the keys and values under `env` and `headers` is reported in `claude mcp list` and `/mcp` by field name only, as in `Leading or trailing whitespace in: headers.Authorization`. The value is used untrimmed until you edit it.

**Scope conflicts.** When one name has different endpoints in several scopes, the warning in those same two places quotes each endpoint with `${VAR}` unexpanded. Remove the extras with `claude mcp remove <name> --scope <scope>`. OAuth sign-ins are stored per endpoint, so each definition needs its own.